**`expires_at` and `ended_at` in a sample Message Batch**

`expires_at` and `ended_at` are timestamps on a Message Batches API batch object, alongside `created_at`. In the Claude Cookbook example from October 8, 2024, run with the Anthropic Python SDK's `client.beta` methods, `expires_at` fell exactly 24 hours after `created_at`. The `ended_at` value came about 17 seconds after creation, and all four requests in that batch succeeded. These timings describe that particular run.

```text
Created: 2024-10-08 00:46:30.694748+00:00
Ended: 2024-10-08 00:46:47.283392+00:00
Expires: 2024-10-09 00:46:30.694748+00:00
```